The head of a research team requests one funding roundup across several sectors. The combined list passes a hundred companies, yet one niche sector turns up only a handful of names. The S&P Global funding-digest skill, in the anthropics/financial-services repository, covers both extremes. For multi-sector digests with 100+ companies, Claude batches all API calls in groups of 15–20 and prioritizes depth on notable deals over completeness on minor ones.

The thin sector points to a problem with its seeds, the starting companies whose competitors are looked up to widen the list. If competitor expansion returns very few results for a sector, the seed companies may be too niche. The skill's fix is to add 2–3 more well-known names and re-expand.